**Re-pricing a counter and checking an estimate later**

So that a counter-offer can be re-priced without reopening anything, and so the estimate can one day be compared with the job's actuals, an operation record stays with each quote; `reference/hours-ladder.md` defines its fields. The internal sheet separately tabulates each operation's hours: the ladder rung (ranked source) used, path, cutting-data basis, setup and run with range, variance against the other rungs and its drivers, and a toolpath check if the CAM path ran. That hours-basis table also holds the internal-only `cost_down_proposals`. Both are outputs of `quote-build` in Anthropic's Claude for Manufacturing plugin.